**The tradeoff of background compaction**

Background compaction on the Claude API sends the on-demand summary request (beta `compact-2026-09-04`) separately so that no turn waits for it. Its price is a higher peak prompt size, since any turn sent before the summary is ready still includes the full history. In the Claude Cookbook's latency demo from November 2, 2026, the prompt topped out at about 70,000 tokens in this mode, against about 56,000 with compaction at a 50K-token threshold and about 96,000 with no compaction.